Priya runs customer success at a mid-sized logistics firm. One of her account managers has a call next week with a client who is furious about a missed delivery window, and she wants him to face that anger once before it counts.

Yoodli was made for this kind of rehearsal. It is a secure, experiential learning platform from a software startup in North America, built on the Claude Platform. It uses AI sales roleplays so that enterprise teams can practice high-stakes conversations before they happen. Anthropic's case study names three uses: sales reps rehearse discovery calls, customer success teams prepare for escalations, and leaders practice difficult feedback conversations. The other party is an AI persona, a simulated character that listens, pushes back and stays in character. Priya's account manager would practice the escalation against such a persona first.